On the settings screen of a band-name brainstorming site there is a slider labeled "safe" at one end and "wild" at the other. Moving it changes values in the API request that tune how varied Claude's word choices are. The developer points the site at `claude-sonnet-5-6`, drags the slider, and gets a 400 error instead of a list of names.

Those values are sampling parameters, and they are a likely cause. A request to Claude Sonnet 5.6 that includes sampling parameters can return a 400 error. The developer should find where the slider's values enter the request and compare them with "Request requirements" in the Claude Sonnet 5.6 migration guide, at https://platform.claude.com/docs/en/models/sonnet-5-6/migration-guide#request-requirements. Forced tool use and prefill can trigger a 400 on this model too, so the same request is worth checking for both.